**Why did my export miss an Artifact published while it was running?**

*I paged all the way to the end with no filters. A teammate published an Artifact halfway through the run, and I figured new items would be waiting on the last page. It wasn't there.*

New items don't necessarily come last. In the Claude Compliance API, `GET /v1/compliance/apps/code/artifacts` sorts by Artifact identifier rather than by creation time. An Artifact published mid-export can get an identifier that sorts before your cursor, meaning the position your pagination has already reached, and that run never sees it.

If you need an export that is complete as of a point in time, wait until publishing quiesces (people have stopped publishing) and then enumerate the whole list again.